**I review benchmarks skeptically. Were the 10 BrowseComp problems behind Anthropic's orchestrator savings drawn at random?**

No, they were selected from a 26-problem slice of BrowseComp, the browsing-agent benchmark. A problem was kept if it met two conditions. The delegated configuration, a Claude Fable 5 orchestrator with one Claude Sonnet 5 worker, had to be right in all 5 of its runs, and Claude Fable 5 alone had to be right in both of its archived runs.

The 50 delegated runs in the cost comparison are the very runs used for that selection, so their perfect record is built in. Only Claude Fable 5 alone was run again on the ten problems. Counting 20 archived runs and 50 new ones, it was right in 68 of 70.